**Lab exercise: trying Claude search result citations before your retriever exists**

A retrieval pipeline can be prototyped with hand-written passages. The Claude Messages API accepts `search_result` blocks straight in a user message, and testing and development is one of the situations this suits. The same request shape later carries pre-fetched content from your search infrastructure, cached results from previous queries, or output from an external search service.

With the Python SDK, import `SearchResultBlockParam` and `TextBlockParam` from `anthropic.types`. List the search results first and finish with a text block that asks the question.

```python
from anthropic import Anthropic
from anthropic.types import SearchResultBlockParam, TextBlockParam

client = Anthropic()

fixture = SearchResultBlockParam(
    type="search_result",
    source="kb://library-hours",
    title="Opening Hours",
    content=[TextBlockParam(type="text", text="The library closes at 8 pm on weekdays.")],
    citations={"enabled": True},
)

response = client.messages.create(
    model="claude-opus-5-6",
    max_tokens=1024,
    messages=[
        {
            "role": "user",
            "content": [
                fixture,
                TextBlockParam(type="text", text="When does the library close on Tuesday?"),
            ],
        }
    ],
)
print(response)
```

Keep `citations={"enabled": True}` in place, since citations are disabled by default.

Now inspect the printed response. Any citation that `claude-opus-5-6` attaches to this fixture has `type` equal to `"search_result_location"`, along with six more fields: `source`, `title`, `cited_text`, `search_result_index`, `start_block_index` and `end_block_index`.

The fixture has a single text block, so the range is predictable. The start index is 0-based and inclusive, and the end index is exclusive, so a citation of the first block alone shows `start_block_index` 0 and `end_block_index` 1. An end index equal to the start index never occurs.